Agents created before an operator adds server-wide web limits may not fit the new rules on a self-hosted Claude Managed Agents server. Any existing agent that conflicts should be updated before sessions are started with it. The limits to check each agent against are the ones set through `web_tools.allowed_domains`, `web_tools.blocked_domains` and `web_tools.max_content_tokens`.